Breaking changes may force updates to a Terraform configuration that manages Anthropic resources, because the provider behind it is still pre-release software. Two sets of terms govern its use: the user's own agreement with Anthropic (the Commercial Terms of Service are the example given) and the Beta Services section of the Service Specific Terms. These conditions are stated in the public beta notice at the top of the README for the Anthropic Terraform provider, in the anthropics/terraform-provider-anthropic repository.